**`CLAUDE_CONFIG_DIR`**

`CLAUDE_CONFIG_DIR` overrides Claude Code's configuration directory, which is `~/.claude` by default. All settings, session history, and plugins are stored under whichever path it names. You can set the variable in your shell, in user settings, or in managed settings. Project and local settings cannot set it; Claude Code ignores it there.

Inside a settings file the path must be absolute, since no shell expands `~` or `$HOME` in those values:

```json
{
  "env": {
    "CLAUDE_CONFIG_DIR": "/home/you/.claude-work"
  }
}
```